A reading like "1 of 2 workspaces active" in Claude Console means one workspace isn't active for the program yet, and a workspace remains inactive until it meets the requirements. To resolve it, look along that workspace's row for any cell marked "Not set," "Not met," or "Allowed," select the cell, and follow the fix. The row is in the **Workspaces** table, reached from the Programs page by selecting the card for your Cyber Verification Program (CVP) tier.